**The clock icon in the Claude Code VS Code extension**

The clock icon sits in the prompt box, the input at the bottom of the chat panel, and tracks when the prompt cache expires. Once the cache has expired, Claude's next response can be slower and more expensive. It is one of two indicators in the prompt box; the other, the context indicator, shows how much of the context window is used.